Diego, a backend developer, has a plan for when his company absorbs work-email Claude accounts. He will ignore the prompt, take the new company account, and keep his old personal one on the side for reference.

That plan fails under a Claude Enterprise domain claim, the step that routes everyone on the company's email domain into its organization. The original personal account is deactivated in every case. It happens if Diego brings his conversations and projects along, if he chooses to start fresh, and if he makes no choice and receives a fresh account by default when the 30-day window closes.

To keep his history, Diego should choose within the window to bring conversations and projects into his new organization account. He should also export any custom skills beforehand, because those don't carry over in a personal-account migration.